**Q: I'm brand new to administering Claude for Government. How would I see who is using up our balance, and will anything tell me before we run short?**

The admin console handles the first part. Claude for Government administrators can track usage there per user and per model, so consumption can be viewed by person or by the model being used. For the second part, the product has automatic burndown alerts, which warn administrators before the balance runs low. The balance matters because Claude for Government usage is purchased in fixed increments with a hard not-to-exceed cap. Anthropic listed both features in its July 7, 2026 announcement.